**Q: I'm pretty new to webhooks. Say my server never gets one of the Zoom events, maybe a meeting ending. Is my stored meeting state just wrong forever? What am I supposed to do about that?**

The Zoom plugin for Claude addresses this with what it calls reconciliation. Its guide "Automatic Skill Chaining: REST API + Webhooks" lists, among its failure-handling minimums, a periodic REST poll to repair missed webhook events. Webhooks push changes to your service as events, but your service should also query the Zoom REST API on a schedule and correct its stored state where an event never arrived. A missed `meeting.ended` event is a good example: the guide's sample code uses that event to mark a meeting `ended`, so without it the record stays stale until a poll fixes it.